**Deciding how much to send**

A product analyst named Wei pastes every related report into Claude before asking anything, just in case. Usage has climbed higher than he planned, and he doesn't know what he can trim without hurting the answers.

"How context affects Claude's performance and cost" on Claude Academy is built around this choice. It starts from the point that everything Claude knows was either baked in during training or is part of the current context. From there it teaches where Claude's answers come from, where a person might be using more tokens than expected (tokens being the unit in which Claude usage is measured), and how to be intentional about the tradeoff between cost and quality. Wei can locate it in the "Going deeper" part of Claude Academy's "How AI works" collection.